**Install order for `bubblewrap` and `socat` on Linux**

`bubblewrap` and `socat` are Claude Code's sandbox dependencies, which the Claude Desktop Code session sandbox needs on Linux devices and SSH hosts. Their install order matters. Once both packages are on the machine, a user for whom `bubblewrap` can't start sees every sandboxed shell command fail. The recommended sequence is `bubblewrap` alone, then a check that it starts, then `socat` only if every check passes. While `socat` is absent, shell commands run unsandboxed unless a setting requires the sandbox.